A cluster administrator shares GPUs among several teams and worries that an AI-driven design run might scatter files around or delete another group's jobs when it tidies up.

The guide for Binder Gauntlet, a skill in Anthropic's anthropics/life-sciences repository, describes the boundaries of a run. Claude writes every output file to the user's working folder or work volume, and writes nothing back to the repository. The machine or image, the weights, the volume and the jobs all remain the user's.

On a cluster, the session creates objects only in the namespace that the user names. It labels everything it creates, so that it can remove only those objects. At clean-up, which the user requests, it removes only objects carrying that run's labels, by name, and keeps the volume until told otherwise. The cluster rules are in the skill's `cluster/README.md`.